Error bodies from the Claude API can be examined in Anthropic PHP SDK middleware, the code that wraps each HTTP request, because a 4xx or 5xx status comes back from the `$next` closure as a response. The SDK's typed exceptions wait until the entire chain has finished, and until then the response can also be swapped for another. Pass streaming bodies through without reading them, since rewinding one is impossible. For any other body that you read, the SDK still needs something to decode, so rewind it or return `$response->withBody(...)` with a new body.